**Reading `wrkspc_01JwQvzr7rXLA5AGx3HKfFUJ` in a decoded token request**

An ID such as `wrkspc_01JwQvzr7rXLA5AGx3HKfFUJ` names the workspace in which an agent's session is running. It appears in the workload authorization grant, the JWT that Anthropic signs when an agent in Claude Managed Agents needs an access token for an MCP server (the feature is in beta). An authorization server can use it to narrow access. Anthropic supplies it in the `workspace` claim, and supplies the string `managed_agents` in the `platform` claim.